**Avoiding a wrong figure in a digits-only reply**

An application wants a total from Claude with no words around it, so it asks for the number alone. Where that request sits can affect the result on Claude Sonnet 5.6: the model might miscalculate unless the instruction precedes the question. In a Claude API request to Claude Sonnet 5.6, the user message should therefore open with the instruction, for instance "Answer with the number and nothing else," and pose the arithmetic question after it.